# Progressive privacy masking in Zoom co-browsing

Co-browsing lets a support agent view a customer's web form in real time. The Form Completion Assistant use case in the partner-built Zoom plugin, found in Anthropic's knowledge-work-plugins GitHub repository, pairs the Zoom Cobrowse SDK with progressive privacy masking, which hides fields according to how sensitive they are.

It defines two tiers. Tier 1 covers SSNs, passwords and credit cards, which are fully masked and never visible to the agent. Tier 2 covers bank account numbers and tax IDs, which are masked by default and can be unmasked with consent.

Each tier is written as a string of CSS selectors, and masking is configured through the `piiMask` settings object:

```javascript
const tier1Fields = ".pii-mask, [data-privacy='full']";
const tier2Fields = "[data-privacy='optional']";

const settings = {
  piiMask: {
    maskType: "custom_input",
    maskCssSelectors: tier1Fields,
  }
};
```

Here `maskType` is `"custom_input"`, and `maskCssSelectors` names the fields to hide from the agent. The example passes only `tier1Fields` to it. The variable `tier2Fields` is declared but is not used in these settings.

The use case's workflow example, a loan application, shows the effect from the agent's side. After joining at Step 2, the agent can see all of the form apart from the masked SSN and date of birth fields. The agent points to each field with the pen tool and talks the customer through it, saying "Enter your SSN" and then "Now your date of birth". The typed SSN reaches the agent's view as `***-**-****`. The session ends once the form has been submitted.